**The chat did not change, yet its cache was lost: new documents in a Claude prompt**

A legal research tool swaps the retrieved documents in its system prompt and leaves the chat messages alone, yet the cached conversation history is no longer reused. Order explains it. The request has four prompt caching breakpoints running tools, instructions, RAG documents, conversation, and a change invalidates its own segment plus whatever follows. Only the first two segments, tools and instructions, survive. The cause is forward invalidation across `cache_control` breakpoints in the Claude Messages API. On models with preserved thinking, this swap also risks a 400 error if the request returns thinking blocks.